**Q: Agent can't find a table or gets locked out. Does Anthropic's analytics skill template cover that?**

It reserves a spot for it. The warehouse skill template in the appendix of "How Anthropic enables self-service data analytics with Claude" (June 3, 2026) has a Troubleshooting Guide, and one of its headings is "When Information Is Missing". That heading names four situations: missing tables, access denied, outdated docs and unknown enum values. The published version is a placeholder, so it marks where the instructions for each case go without spelling out the steps:

```
### When Information Is Missing
- [missing tables / access denied / outdated docs / unknown enum values → what to do]
```